**Q: My assumption is that the templates I upload during ip-legal setup are only for reference, and letters still come out on a stock form. True?**

That assumption is mistaken. In the ip-legal plugin from the anthropics/claude-for-legal repository, the practice documents you share during the cold-start interview feed five skills: /cd (cease-and-desist letters), /takedown, /oss, /portfolio and /clause. According to the interview script, those skills reuse your templates, enforcement triggers and portfolio data directly instead of defaulting to generic forms. The documents in question include your cease-and-desist template, enforcement playbook, open source policy, portfolio list, brand guidelines and standard IP clauses.